**Since `medium` is the default effort for Claude Opus 5.5, I assumed it's the smartest first pass before escalating failures to `high`. True?**

Anthropic's SWE-bench Pro escalation figures for Claude Opus 5.5 favor starting lower. Each policy below re-runs the first pass's failures at `high`:

| First pass | Solved | Cost |
| --- | --- | --- |
| `low` | 96.4% to 97.5% | about $0.17 USD |
| `medium` | 96.0% to 97.1% | about $0.24 USD |
| `high` | 96.9% | $0.31 USD |

The solve rates were close, while both the `medium` start and the `high` start cost more than the `low` start. These numbers come task by task from runs of September 19 to 20, 2026, on Anthropic's subset of a public benchmark, so check them against your own workload.